**Q: How many kinds of problem does clean-data-xls check for, and what are they?**

Nine. The detection step of the clean-data-xls skill, which belongs to the financial-analysis plugin in Anthropic's anthropics/financial-services repository, lists whitespace, casing, number-as-text, dates, duplicates, blanks, mixed types, encoding and errors. Number-as-text covers numeric values that the sheet stores as text. Mixed types refers to a column where a few entries differ in kind from the rest. Encoding covers garbled and non-printing characters, and errors means spreadsheet error values such as `#REF!`. The skill has Claude look for these issues after scoping the data and before proposing any fixes.